Sorting by cloud vendor seemed natural to the developer of a real-estate listing writer, so her config file has one "Google" bucket that decides which Claude workloads get monitoring. The product uses Messages API requests and is adding Managed Agents sessions.

For OpenTelemetry tracing, the vendor-neutral standard that records requests as traces of steps called spans, that bucket has to split. The two Google Cloud offerings fall into different groups:

- **Messages API and Managed Agents, all models:** the Claude API, Claude Platform on AWS, Claude Models on Google Cloud (Anthropic managed).
- **Messages API only, all models:** Amazon Bedrock, Amazon Bedrock (bedrock-runtime), Claude Models on Google Cloud (Google managed), Microsoft Foundry.

The Google managed offering sits beside Bedrock and Foundry, while the Anthropic managed one sits beside the Claude API. Her config should key on the full offering name and expect Managed Agents tracing only from the first group.